Rejections appear now and then in the logs of a furniture store's delivery-scheduling agent. A manager pushes an updated instruction, the API refuses it, and the identical request works a minute later. The developer tried bundling it with a customer message and was refused again.

Timing explains the pattern. In Claude Managed Agents (beta), a session waiting on pending tool events is idle with the stop reason `requires_action`. In that state the API rejects a `system.message` event (mid-session system-level context, on supported models) sent on its own or with a `user.message`, until the pending tool events are resolved.

There are two ways through: resolve the pending events first, or put the `system.message` after a tool result event in the same request. Sessions with async tools have one narrow exception: they can accept a `user.message` followed by a `system.message`. A standalone `system.message` isn't covered by it.